# Anatomy of `runner-scaffold.mjs`

Three parts make up an eval of a Claude-powered application: a set of input examples, a way to run the app against each one, and a way to grade each output. The Claude API skill, whose eval workflow starts with `/claude-api build-eval`, supplies a skeleton for the program that ties them together at `shared/evals/report/runner-scaffold.mjs`. It is meant for projects that have no eval runner yet. The file is copied into the repository and executed with `node` or `bun`, whichever is on PATH.

The project-specific work is confined to three functions that have to be filled in: `loadCases`, `runCase` and `gradeCase`.

Four flags form the command-line surface: `--variant`, `--model`, `--reps` and `--timeout-s`. A variant is one version of the app under test, named `baseline` or `v<N>`. The scaffold already has the shape that the hillclimb loop (`/claude-api hillclimb`, which adds variants over successive rounds) expects, so introducing `v2` later costs one flag and no refactor.

Eight behaviors come built in:

- rep-aware filenames, with resume
- handling of a frozen pairwise reference
- a read-only `_state.json`
- jittered backoff
- a wall-clock ceiling for each case
- a served-model assertion
- a harness-integrity gate
- a failure sidecar

The harness-integrity gate is the one that a newcomer meets first. A fresh copy exits with code 2 and keeps doing so until it has been run once with `--approve-harness`. When an AI agent builds the eval, the agent does not pass that flag. The approval belongs to the human user, so the agent hands that run over to the person it is working for.